Claude Managed Agents lets a run that goes wrong be opened in the Console, where each step the agent took can be seen. It also keeps scheduled runs on the deployed version of an agent while a change is being tried out, so a half-finished edit doesn't end up in the next run. Shahboz Ibragimov, a business development representative on Anthropic's Japan team, described both behaviors in October 2026 from his experience running his own fleet.